**Can Claude Code start my dev server and keep editing files while it runs?**

*Q: I asked Claude Code to start my dev server and I'm worried it will just sit there waiting, since a server never exits. Is there a way around that?*

Yes. For long-running processes like a dev server or a watch build, Claude can set `run_in_background: true` on its Bash tool call. The Bash tool is how Claude runs shell commands, and with that parameter the command becomes a background task, so Claude carries on with other work while the process stays up.

To see what is running in the background, or to shut one of those processes down, type `/tasks` in your Claude Code session. That command both lists background tasks and lets you stop them.